**Q: `mcp_server_name` in an `anthropic_beta_agent` MCP toolset is just a label I can pick freely, right?**

No. In the Anthropic Terraform provider's `anthropic_beta_agent` resource, `tools.mcp_toolset.mcp_server_name` is the name of the MCP server whose tools the entry configures, and it must match a server name from the agent's `mcp_servers` array. The value is a string of 1-255 characters.

```terraform
tools = [{ mcp_toolset = { mcp_server_name = "example-server" } }]
```

Here `example-server` has to be the name of a server declared in `mcp_servers`. The link runs the other way too: every server in `mcp_servers` must be referenced by an `mcp_toolset` in `tools`, and unreferenced servers are rejected.